The integration-management skill, part of the corporate-legal plugin in Anthropic's claude-for-legal repository, treats the full purchase agreement (PA) as its ideal input because it produces the most complete tracker. The PA's Required Consents schedule and post-closing covenants section are the authoritative source for hard deadlines and legal obligations. When the agreement is uploaded or available at a connected document path, Claude is to read the post-closing covenants, Required Consents schedule, survival periods, escrow terms and earn-out provisions.